A developer who wants a Claude agent but would prefer not to write the agent loop has an option that runs both the loop and the tools for them. With the Messages API that loop would be the developer's own code to write. The option that handles it instead is Claude Managed Agents, which is available in beta.